**Q: I'm new to Eksplane and have an app I'd like to run on it. Is there something in the Claude plugin that gets an application ready, and which pieces does it cover?**

Use the onboard-app skill in the Eksplane plugin for Claude, which prepares an application to run on Eksplane. The marketplace listing names four pieces that it covers: the Dockerfile, the workload Helm chart and its values, the ECR repository, and the paired CodeBuild image/release projects in `app_deploy`. Onboarding is the preparation stage. Shipping an application release is described under a different skill in the same plugin, called deploy.